Helena leads a team building an oral history archive, where long interview transcripts wander between topics with no headings. She wonders whether software could group the lines that belong together by meaning before they are retrieved into prompts for Claude on Vertex AI.

In a RAG (Retrieval Augmented Generation) pipeline like hers, that method is semantic-based chunking, the most sophisticated way to split documents into retrievable chunks. It typically has three steps:

1. Break the text into sentences.
2. Measure semantic similarity with NLP (natural language processing) techniques.
3. Group related sentences into coherent chunks.

It can produce the highest quality chunks, but it is computationally expensive and more complex to implement. For most applications, simpler approaches work well enough. Helena's team can try a simpler method on the transcripts first and weigh the extra cost and effort after seeing the results.